Microsoft Foundry has two sets of supported models for task budgets, one per hosting option. Task budgets are a Messages API beta that sets an advisory token total for an agentic loop. Foundry (hosted on Anthropic) supports 14 models, among them Claude Fable 5.2, 5.1 and 5, Claude Mythos 5.2, 5.1 and 5, Claude Opus 5.6 and Claude Opus 4.7. Foundry (hosted on Azure) supports six: Claude Opus 5.5, 5 and 4.8, Claude Sonnet 5.6 and 5.5, and Claude Haiku 5.5.